Mei wrote the code that removes a customer's record when they uninstall her team's Zoom app, but she has never seen it run. She needs a check she can repeat before submitting. The Zoom plugin's Marketplace Publishing & ISV Guide tests deauthorization by simulating the `app_deauthorized` webhook, the event for an uninstall, with a test `account_id`. It then looks up that account's installation and asserts the result is null, which confirms the installation was deleted.

```javascript
async function testDeauthorization() {
  // Simulate deauth webhook
  await simulateWebhook('app_deauthorized', {
    account_id: testAccountId
  });

  // Verify cleanup
  const installation = await getInstallation(testAccountId);
  console.assert(installation === null, 'Installation should be deleted');
}
```

If the assertion fails, the cleanup is not working, and the guide counts missing deauthorization handling as a common reason for Marketplace rejection.